Access Transparency is designed to let a customer see when Anthropic personnel access its content, and that access happens only under defined conditions. Two purposes permit it: safety review and incident response. Human access also occurs only under a published reason code. For an eligible organization with the feature enabled, views of retained covered content show up as `anthropic_access` activities in the Compliance API Activity Feed.